**`claude-fable-5-1`**

`claude-fable-5-1` is the model ID of Claude Fable 5.1, launched on September 1, 2026 as the successor to Claude Fable 5 for long-running agentic coding, knowledge work, and research. It was released on the Claude API, Claude in Amazon Bedrock, Claude Platform on AWS, Claude Models on Google Cloud (Google managed), and Claude in Microsoft Foundry. Like Claude Fable 5, it requires 30-day data retention and isn't available under zero data retention unless Anthropic expressly authorizes it.